**Why an agent searches again for a tool it already found**

A Claude Agent SDK agent can find a tool, use it over several turns, and later look for that same tool a second time. The repeat search follows compaction: a discovered tool stays in context only until the SDK compacts the messages where the discovery happened. This is the expected lifecycle under tool search, the feature that loads tool definitions on demand, and the agent repeats the search when the need for that tool next arises.